**`tool_use_limit_reached_error` and the stops that act like it**

`tool_use_limit_reached_error` reports the tool use limit, and `compaction_limit_reached_error` reports the compaction limit, in Claude Managed Agents (beta). On the primary thread of a session with async tools, new calls can run after either one. Your next message leaves scripts open, and the agent can read it before they end. A `billing_error` has the same effects, as does another `exhausted` error (a `session.error` whose `retry_status` type is `exhausted`) from a model request. After a `billing_error`, however, the `auto` permission policy can deny a call because of the error.